**Re-sweeping effort**

A re-sweep repeats a Claude API effort sweep, the comparison of cost and quality across effort settings, once the earlier result may no longer hold. Three events call for one: a model migration, a major prompt change and a workload shift. The need arises because each curve describes one workload on one model. To make the repeat possible, the sample requests and the outcome check are kept in the place where the sweep report says they live.